**SEP-1036 requirements for servers**

SEP-1036 (created 2025-07-22, Final) introduced URL mode elicitation to the Model Context Protocol (MCP), letting servers direct users to a URL for interactions that bypass the client. Servers that implement it must:

- Bind elicitation state to authenticated user sessions
- Verify user identity at the beginning and at the end of a URL elicitation flow
- Implement appropriate rate limiting

The proposal preserves the accepted design, while the current MCP specification and its changelog hold authoritative requirements.